Every few minutes, a parcel-locker startup's pipeline downloads the whole day of Claude organization events again and throws away nearly all of it as already seen. The team wants new events sooner, and it has a database with room for one more value.

Cursor-driven incremental reads of the Compliance API Activity Feed fit all three conditions: lowest latency from activity to ingestion, no re-reading of drained pages, and durable storage between runs. A cursor is a value saved from one response and sent on the next request. It is an opaque string and must not be parsed.

```bash
# before_id is the first_id from a previous response
curl --fail-with-body -sS -G \
  "https://api.anthropic.com/v1/compliance/activities" \
  -H "x-api-key: $ANTHROPIC_COMPLIANCE_ACCESS_KEY" \
  -H "anthropic-version: 2026-10-21" \
  --data-urlencode "limit=5000" \
  --data-urlencode "before_id=activity_01DeFgHjKmNpQrStUvWxYzAb"
```

The pipeline pages until `has_more` is `false`, and only then persists `first_id` from the final response, unchanged, as the next run's `before_id`.